An internal-tools engineer at a manufacturer already captures individual clicks when colleagues demonstrate tasks. Now she needs to bundle them into named, reusable recordings and track how often each one runs.

Anthropic's May 13, 2026 guide to computer and browser use with Claude gives an example `SavedWorkflow` Python dataclass for recorded demonstrations. It holds an `id`, a `name`, `steps` (a list of `WorkflowStep` objects, each a single recorded action), an optional AI-generated `description`, an optional `start_url`, `created_at`, and `usage_count`. Only `id` and `name` lack default values.

```python
from dataclasses import dataclass, field
from typing import Literal, Optional

@dataclass
class WorkflowStep:
    action: Literal["click", "type", "navigate", "scroll", "select"]
    description: str
    timestamp: float
    selector: Optional[str] = None
    coordinates: Optional[dict] = None
    url: Optional[str] = None
    screenshot: Optional[str] = None
    viewport_dimensions: Optional[dict] = None
    speech_transcript: Optional[str] = None
    value: Optional[str] = None

@dataclass
class SavedWorkflow:
    id: str
    name: str                                # e.g. "Submit expense report"
    steps: list[WorkflowStep] = field(default_factory=list)
    description: Optional[str] = None        # AI-generated summary of the workflow
    start_url: Optional[str] = None
    created_at: float = 0.0
    usage_count: int = 0
```